An admin dashboard for an online course platform shows the lecture notes that instructors uploaded for Claude. As the library grows, some uploads are missing from the dashboard, and no error appears. The Python code reads the Claude Files API like this:

```python
for f in client.files.list().data:
    print(f.filename)
```

The cause is `.data`. In the Anthropic Python SDK, the `.data` attribute of the `client.files.list()` result holds only the first page of files, so anything on later pages is skipped. Iterating the result itself makes the SDK auto-paginate across all pages:

```python
for f in client.files.list():
    print(f.filename)
```

Keep `.data` for cases where the first page alone is what you want. Both snippets assume `client = anthropic.Anthropic()` on SDK 0.124.0 or later, where `client.files` works with no beta header. The Files API is not offered on Amazon Bedrock or Google Vertex AI.